### Staying on the stream while the session waits for your answer

A Claude Managed Agents session also reports idle when the next move belongs to the client. A Python loop that quit on every idle event would therefore walk away in the middle of an exchange. The loop has to look at why the session went idle and keep reading when the reason is `requires_action`. In a `match event.type:` block, a guard on the `session.status_idle` case expresses that rule.

```python
match event.type:
    case "session.status_idle" if event.stop_reason.type != "requires_action":
        break  # idle for any other reason ends the loop
```